Availability of the code execution tool, the sandbox in which Claude runs Bash commands and handles files, extends to every model through the Messages API. Four platforms offer it:

* Claude API
* Claude Platform on AWS
* Claude Models on Google Cloud (Anthropic managed)
* Microsoft Foundry (hosted on Anthropic)

One model has a limit within the tool: Claude Haiku 4.5 lacks programmatic tool calling and REPL state persistence, so the newer tool versions behave like `code_execution_20250825` there.